**Common mistakes listed in the Zoom plugin's PKCE guide**

The Zoom plugin's PKCE guide, part of Anthropic's knowledge-work-plugins repository, lists three common mistakes in implementing PKCE (Proof Key for Code Exchange) for Zoom OAuth. The first is not storing the `code_verifier`, the random secret the app generates. The second is setting `code_challenge_method` to the less secure `plain` instead of `S256`, which uses SHA256 hashing. The third is exposing the `code_verifier`, for example by including it in the authorization URL.